**How bad would it be if our MCP Registry token sat in a normal repo secret? It only publishes this one server, and only Owners can use it, right?**

Both assumptions are off. Authenticating to an organization namespace on the MCP Registry (in preview) yields a token that can publish, and overwrite, **any** server under `io.github.<org>/*`, including servers from other repositories. Treat it as a high-value credential. The question to ask is who can get code to run in a GitHub Actions job where the secret is exposed. For a plain repository secret, the default answer is every repository writer, through branch or tag pushes, and not just org Owners. So a plain secret silently extends publishing power to anyone with write access. Storing it as a protected Environment secret closes that gap.